**Q: Participant object in Zoom Video SDK for Windows: what is it, and what can it tell me?**

A participant is represented by `IZoomVideoSDKUser`. You obtain one from `session->getMyself()` or from callbacks. The Windows API reference in the Zoom plugin of Anthropic's knowledge-work-plugins repository lists methods for identity, role and media state.

For identity, `getUserID()` returns the unique user ID and `getUserName()` returns the display name, both as `const zchar_t*`. For role, `isHost()` and `isManager()` each return a `bool`. For media state, `getVideoStatus()` returns a `ZoomVideoSDKVideoStatus` with the video on/off state, and `getAudioStatus()` returns a `ZoomVideoSDKAudioStatus` with the audio mute state.

```cpp
IZoomVideoSDKUser* me = session->getMyself();
bool host = me->isHost();
ZoomVideoSDKAudioStatus audio = me->getAudioStatus();
```